**I never remember what I named things. Am I right that I can say something loose like "same as last time" and the report-builder skill will work out which report I mean?**

Yes. The report-builder skill in Anthropic's small-business plugin assumes owners rarely use a report's exact name, so it has Claude match a request to a saved report by intent. "Same as last time" points to the most recently run report. "Run the weekly one" means the only report with a weekly cadence (how often it runs), and Claude is to ask which one if several are weekly. "The Monday numbers" means the report whose cadence is Monday, and "my sales report" means the report whose primary metric is sales.